At a small design agency, the developers each picked their own AI coding agent. Fatima, who writes the onboarding notes, wants one instruction that teaches any of these agents to build interactive interfaces for Model Context Protocol (MCP) servers, instead of a separate paragraph per tool.

The Vercel Skills CLI (`https://skills.sh/`) suits this, because it installs skills across different AI coding agents. Skills are folders of instructions and resources that an agent loads when relevant. The one she needs is the MCP Apps skill, `create-mcp-app`, which lets an agent with Skills support scaffold an MCP App, an interactive UI application combining MCP tools and resources. Her notes need one line:

```bash
npx skills add modelcontextprotocol/ext-apps
```

Colleagues who use Claude Code may also install it directly through Claude Code's `/plugin` commands, and copying the skill by hand is a third route.